`/analytics/cost` is where today's dollar figures for Claude API usage are read, since no legacy report carries them. It is usable for a before/after comparison once its `data_refreshed_at` covers both sides. Token counts have another route on the same day: a Console organization can read `usage_report/messages` with hourly buckets, using that report for both the before and the after period.